A second-year doctoral student in soil microbiology keeps a notebook of half-formed project ideas and has no method for deciding which one deserves three years of her life. She wants something more orderly than rereading the list and picking a favourite.

The Scientific Problem Selection skill for Claude fits her goal. It is a systematic workflow, based on Fischbach et al., 2024, that guides scientists from initial ideation through project execution, and its purpose is to help them choose high-impact problems. Because it begins at the stage of generating ideas and continues into carrying out the work, it applies both to her notebook today and to the project she eventually starts. As an individual Claude user, she downloads the scientific-problem-selection ZIP file, opens skills in Claude, selects Add, chooses the upload option, and selects the zip file.